**Q: Does Claude Haiku 5.5 reason before answering by default? Can I switch that off?**

Yes to both, with one condition. Thinking is the model's reasoning step before its reply, and on Claude Haiku 5.5 it is on by default. Adaptive thinking is the only thinking mode this model supports.

A separate parameter, `effort`, runs from `low` through `max` on Haiku 5.5 and defaults to `medium`. Turning thinking off depends on that level. Haiku 5.5 accepts this `thinking` value in a Claude API request only when effort is `high` or below:

```json
"thinking": {"type": "disabled"}
```

The default of `medium` meets the condition, so you can disable thinking without changing effort. If you raise effort above `high`, leave thinking on.